**Pointing a write at the right Plugin and the right audience**

A Claude Enterprise administrator writing an installation setting through the Plugins API has to say which Plugin is meant and whose setting changes. To reach the organization-wide setting, the last path segment is the literal `organization`. To reach one RBAC Group's own setting, it is that group's `rbac_group_` ID. This segment is the `target` parameter. The Plugin is identified earlier in the URL by its `plugin_` ID, the `plugin_id` parameter of the Set Plugin Installation Setting endpoint:

```
POST /v1/organizations/plugins/{plugin_id}/installation_settings/{target}
```